**Q: Certificates are back in my rebuilt `data/` (no backup, Docker Compose, Claude Enterprise MCP tunnel). I also had to get a new connect token along the way. How do I wrap up?**

Two steps remain.

First, create both containers again. The time for this is after setup passes, or after the certificate copy if copying was your case. There is one exception: if you followed the procedure for switching to a certificate authority (CA) that setup added and it already recreated the containers, skip this step.

Second, deal with the replaced credential. Because your connect token is new, have an Owner revoke the old one. An Owner or Primary Owner reaches the tunnel's page from **Organization settings > Tunnels** in claude.ai. This revocation step applies only when the token is new.